# Questions and answers: upgrading MCP elicitation requests to use defaults

**What did SEP-1034 change in the Model Context Protocol (MCP)?**
Elicitation lets a tool request information from a user on demand, through a schema of simple fields. SEP-1034, created on 2025-07-22 and marked Final, gave every primitive type in that schema an optional default value. Earlier, `BooleanSchema` was the only type that supported one.

**Does a form with pre-filled values need a different request?**
It uses the same `elicitation/create` request as a form without them. A separate request type for forms with defaults was considered in SEP-1034 and declined, since it would have fragmented the API. The default sits inside the field's schema, as in the enum definition in TypeScript:

```typescript
export interface EnumSchema {
  type: "string";
  title?: string;
  description?: string;
  enum: string[];
  enumNames?: string[];
  default?: string; // NEW - must be one of enum values
}
```

**Must a server's older elicitation requests be rewritten?**
They can stay as they are. The proposal reported no breaking changes and full backward compatibility, so a request written without `default` keeps working unchanged.

**Which other designs were on the table?**
SEP-1034 examined three alternatives and adopted none of them: the new request type described above, templates maintained on the server side, and defaults that every schema would be required to provide. It chose to follow the precedent of `BooleanSchema` instead of creating a new mechanism.

**Is SEP-1034 the place to look up present-day requirements?**
The proposal is kept as a historical record of the design as accepted, and it does not reflect protocol changes made after finalization. Authoritative requirements are in the current MCP specification and its changelog.